A student intern has been asked to add her first block to the team's Terraform configuration: a named place for agents' credentials, tagged with its environment. She has not seen the syntax and wants a model to copy.

The Anthropic Terraform provider (public beta) calls this resource `anthropic_beta_vault`, a vault that stores credentials for use by agents during sessions. The provider's documentation gives this example:

```terraform
resource "anthropic_beta_vault" "example_beta_vault" {
  display_name = "Example vault"
  metadata     = { environment = "production" }
}
```

The first quoted string is the resource type and stays as written. `display_name` is the required human-readable name, and `metadata` is optional and is written as a map inside braces. The label `example_beta_vault`, the name `"Example vault"` and the pair `environment = "production"` are sample values, so she swaps in her team's own.